**Q: MCP clients aren't allowed to modify `requestState`, so my server can trust whatever comes back, can't it?**

It can't. In the Model Context Protocol's Multi Round-Trip Requests (MRTR) pattern (specification version 2026-07-28), `requestState` is an opaque string that your server puts in an `InputRequiredResult` and the client echoes back on retry. Clients MUST NOT inspect, parse, or modify it, but that rule only binds clients that follow it. Because the value passes through the client, a malicious or compromised client could try to change it to alter server behavior, bypass authorization checks, or corrupt server logic. Servers therefore MUST validate request state. They MUST treat it as attacker-controlled input, and where it influences authorization, resource access, or business logic, they MUST protect its integrity and reject state that fails verification.